Skills appears among the fields that the Claude Console agent builder walks through when a Claude Managed Agents agent is defined. Two kinds of skill can be attached there: Anthropic skills and custom skills from the organization's library. The field is distinct from Tools, which covers the pre-built agent toolset and MCP tools. Like the rest of the Console agent builder, it is in beta on every model.